Amara maintains an internal helper that attaches a key to outgoing requests in a header called `x-api-key`. Adding a group lookup for the Claude API, she compares her helper with the reference curl example and notices that no such header appears there.

In the example for Get Compliance Group, `GET /v1/compliance/groups/{group_id}`, authentication goes through the `Authorization` header. A compliance API key is read from the `ANTHROPIC_COMPLIANCE_API_KEY` environment variable and sent as a Bearer token:

```bash
curl https://api.anthropic.com/v1/compliance/groups/$GROUP_ID \
    -H 'anthropic-version: 2026-10-21' \
    -H "Authorization: Bearer $ANTHROPIC_COMPLIANCE_API_KEY"
```

The `x-api-key` header is listed for this endpoint as an optional string, and the example leaves it out. To match the example, Amara has her helper send `Authorization: Bearer` followed by the compliance API key, along with `anthropic-version`.